**An alert that fires on files with no marking**

Every morning Kwame, a security engineer, clears false alarms. His rule flags an attachment whenever the label check says `found`, yet many flagged files turn out to have no label.

The rule reads `purview_sensitivity_labels`, the Microsoft Purview sensitivity labels on an uploaded file in the Claude Compliance API's Get chat messages response. Type `found` alone does not mean a label exists, and `found` with an empty `labels` is the only answer meaning the file had none. A rule for labeled files must test the entries of `labels`, not only `type`. An unrecognized `type` counts as an answer that is not known. In Python:

```python
def label_status(info):
    if info is None or info["type"] != "found":
        return "not determined"
    return "labeled" if info["labels"] else "no label"
```

The values come from unsigned text inside the file, so Kwame treats a match as an alert, not proof.